A customer support lead loses every Friday afternoon to turning a long export of user comments into a tidy write-up. She wonders how much of that job an AI tool could take over and how much her team would still do by hand.

Justin Dorfman, Open Source Community Manager at the code intelligence company Sourcegraph, described his own split in Anthropic's Claude Enterprise case study. The steps were to choose a Project in Claude, upload a PDF, and have Claude output a structured report, which he said took seconds. People handled the last stage: "Claude gets it 95% of the way there, and then our team adds final refinements before sending the report to the product managers." The 95% figure is Dorfman's account of Sourcegraph's experience. The one model version he named, when speaking of future plans, was Claude 3.5 Sonnet.